**Sending messages to a running agent (Claude Agent SDK)**

Sending messages to a running agent is a Claude Agent SDK capability that lets an application interrupt Claude's response or attach an image to a message. It is a separate topic from streaming output, which delivers incremental events from the agent once `include_partial_messages` (Python) or `includePartialMessages` (TypeScript) is enabled. The two meet when a turn is interrupted mid-message: the stream is cut off, and the application still receives that message's `message_delta` and `message_stop` events. Before Claude Code v2.1.290, a cut stream could end the turn without `message_stop`.